A freight broker's C# quoting service exposes a rate-lookup tool, and the developer wants Claude to invoke it from code that Claude runs, looping over twenty carriers. Programmatic tool calling is the matching feature on the Claude API, and the C# SDK treats it as non-beta: requests go through `client.Messages.*` with types from `Anthropic.Models.Messages`.

Three types are key. `CodeExecutionTool20260120` is the code execution tool class for this feature, and `ToolResultBlockParam` and `ContentBlockParam` are the other two the developer writes against.

The SDK contains more than one dated code execution class. `CodeExecutionTool20260521` is the one paired with Agent Skills, while programmatic tool calling is listed with the class ending in `20260120`. None of the three key types carries a `Beta` prefix, and the quoting service has no reason to switch to `client.Beta.Messages.*` for this feature.